A read-only root filesystem, a non-root user, and a Linux capability set trimmed of anything unnecessary are three ways to harden the place where an agent's tools execute. When you self-host sandboxes for Claude Managed Agents, a beta feature, these measures are yours to apply, because Anthropic performs no check of what you build and run. This duty is called sandbox image quality and runtime hardening, and it sits on the developer's side of the shared responsibility model.